Claude Opus 4.8 accepts two kinds of input, text and images, and produces one kind of output, text. Its context window is 1M tokens. To turn that number into everyday units, use the current tokenizer, which was introduced with Claude Opus 4.7: 1M tokens corresponds to roughly 555k words, or about 2.5M Unicode characters. Both conversions are approximations and not exact limits.